**Q: clinical-trial-protocol-skill, full mode: what order do the steps run in, and how do I track progress?**

Full Protocol mode in the clinical-trial-protocol-skill (anthropics/life-sciences repository) goes through six steps in sequence: 0, 1, 2, 3, 4 and 5. Before each one, the skill checks the saved metadata. A step that is already recorded as complete gets skipped with this message:

```
✓ Step [X] already complete
```

Progress is reported with a counter in the following form, together with an estimate of the remaining time:

```
Progress: [X/6] steps complete
```

The denominator is 6 because numbering starts at Step 0 and ends at Step 5.